**Stated boundaries and context compaction**

Boundaries you state in conversation, like "don't push", are not saved as rules in Claude Code's auto mode. The classifier, the model that reviews Claude's actions, re-reads them from the transcript on every check. A boundary therefore depends on its message staying in the transcript, and it can be lost if context compaction removes that message. For a limit that must not be lost this way, add a deny rule instead.